**Avoid paying for a training run twice**

A custom tool that launches a paid training job can check, before starting, whether that job is already running or already has a stored result, and hand that back. The same care suits any tool whose second run would change something. The check guards against a rare behavior with async tools on the Claude API, in which Claude passes over the late result and makes a repeat call to the same tool.